The async tools feature of Claude Managed Agents, currently in beta, removes the pause that a long tool call imposes on an agent. With it, the agent goes on working and replies to your messages while its tool calls are still running. An ordinary call behaves differently: the agent is held up until the result arrives. Take a deploy that lasts several minutes. In a session without async tools, that deploy has to end before the agent can answer a question or start on the release note.